Two Managed Agents sessions, which are isolated by design, can be given shared memory by attaching one and the same persistent store to both. The agent treats that store much like a filesystem, writing to it in one session and reading from it in another. The "Agents that remember" workshop from Code with Claude 2026 calls this primitive a memory store.